**Turning on the credits that fast mode needs, by plan**

Unblocking Claude Code fast mode on a subscription means enabling usage credits, the billing allowed beyond included plan usage, and the step varies. On Team and Enterprise, someone with billing access visits **Organization settings > Usage** and turns them on organization-wide. On Pro, Max, or Ultra, the account holder uses the **Usage credits** section under **Settings > Usage** on claude.ai. One command covers two cases, opening that page for individual plans or notifying admins for members without billing access: `/usage-credits`.